An online hardware store runs an agent that cleans up product listings. Input sizes are a surprise, runs stop half done, one session overspent, and the style guide repeats in every request.

Four Claude Platform features apply. Token counting counts a message's tokens before you send it. A task budget tells Claude how many tokens it has for a full agentic loop, so it can plan and finish before they run out. A session budget is a hard spending limit in US dollars on one session, measured at public list prices; a Managed Agents budget's amount is in cents, so "500" is $5.

For the style guide, use explicit cache breakpoints: `cache_control` on individual content blocks chooses exactly what prompt caching stores for reuse. The price of a cache read differs by model.